Eight labels organize the obligations pulled from an AI regulation. An outright ban on a specific AI capability or use falls under prohibited practices; what affected parties may request or invoke falls under rights. Registration, record-keeping and designated responsible persons count as governance. Duties passed down to or up from AI vendors are vendor flow-down. Bias testing, validation and accuracy documentation are accuracy / testing. Mandatory human review, override or appeals go to human oversight, pre-deployment documentation to impact assessment, and disclosures of AI use to users, employees or affected parties to transparency. The scheme comes from the `reg-gap-analysis` skill in the claude-for-legal AI Governance plugin from Anthropic.